Ahead of reporting season, an equity research associate has to prepare notes on a dozen companies. He needs share prices, company financials and analysts' profit forecasts, and he wonders whether one connection to Claude can cover all of them.

According to its Claude marketplace listing, FactSet AI-Ready Data brings four kinds of FactSet content into Claude: global prices, fundamental analysis, earnings estimates and research insights. The stated purpose is to enhance financial analysis, earnings estimates and investment research. The description of the data as "trusted, institutional-quality" is the listing's own wording. The associate's three needs match the first three kinds of content, and he adds the connection with the listing's "Add to Claude" button.